**Q: I built an "Ask the Company" agent in Claude Cowork and it works great for me. Does every teammate have to build their own copy?**

They don't. There are two ways to share it. Once the agent answers your test questions well, publish it as an artifact, which gives anyone in the organization one link to ask.

You can also share the /ask-the-company skill, the saved version of the agent, workspace-wide. The skill carries your sources, your routing table (the reference files that tell Claude where to look and who to point to) and your confidence rules. With it shared, every engineer asks the company the same way, and the answer to "how do I…" stops depending on who happens to be in the channel.